A device administrator is preparing fifty new laptops. His company's console policy tells Claude Code to exit when it can't download fresh rules, but a brand-new machine has never received that policy.

The key involved is `forceRemoteSettingsRefresh`. When it arrives through server-managed settings (Teams and Enterprise), Claude Code reads it from the cached settings. To enforce fail-closed behavior on first launch, and without relying on the cache, he should also set it in an MDM profile or the system `managed-settings.json` file:

```json
{
  "forceRemoteSettingsRefresh": true
}
```

By default Claude Code reads most keys from one managed source, and this flag is an exception. Claude Code honors it when any admin-controlled managed source sets it, even if a cached server-managed payload is also present, so the MDM value isn't ignored. The laptops need access to `api.anthropic.com`, or the CLI exits at startup.